**A conversation about comparing two models on the Claude API**

*Maya:* I want to know whether model B should replace model A in our report generator. I saved A's past outputs, so I can use them as the expected answers.

*Jonas:* That rules the comparison out before it starts. When the question is A versus B, A's outputs must never be the gold.

*Maya:* They are decent answers, though.

*Jonas:* Perhaps, but scoring by match to the reference would reward sounding like A rather than being right. A migration like yours is the worst setting for it. The incumbent comes out on top by construction, and the successor loses points wherever its style differs.

*Maya:* Our other eval has references whose author nobody remembers.

*Jonas:* Then ask around and record the answer as a tag: human-written, human-verified, or a model's outputs. For that third value, note which model.

*Maya:* Suppose they turn out to be model-generated.

*Jonas:* Prefer a rubric or a pairwise judge, one that compares two outputs, over similarity to the reference. The alternative is to have a person verify a sample of the references first.

*Maya:* I could write a rubric today: "the report should be good."

*Jonas:* That has the same weakness as "write a good summary." Picture two independent domain experts looking at one output. If they could reasonably split on pass or fail, your scores reflect the grader's opinion as much as the model's capability. Write criteria on which they would agree.